While prototyping a small agent that renames test files, Ben switched on everything he could find: project instruction files, every skill, several subagents, and two external service connections. He assumed that turning on extras he might never need had no cost.

In the Claude Agent SDK, every extension feature that is enabled adds to the agent's context window. Ben can trim his setup by matching each feature to a goal: CLAUDE.md for conventions, skills for on-demand material and workflows, subagents for isolated subtasks, hooks for logic on tool calls, and MCP for external services. These TypeScript options for `query()` disable user, project, and local settings along with all skills:

```typescript
const options = {
  settingSources: [],
  skills: [],
  allowedTools: ["Read", "Edit", "Bash"]
};
```

Managed policy settings and the global `~/.claude.json` config are still read when `settingSources` is empty.